**Tools meant for the server's own screen**

Oren builds a Model Context Protocol (MCP) server for a design-review product. Some of its tools exist to drive the product's own interface. A customer, Lucia, reports that her Claude Code cloud session shows fewer usable tools than the server has in total, and she asks which setting she got wrong.

Possibly none. When an MCP server lists a tool for its own interface and not for Claude, a Claude Code cloud session counts that tool as unavailable, which produces a count such as `3 of 13 tools available`. Lucia doesn't maintain the server, so for this cause she has nothing to fix.

Oren does maintain it. If he wants Claude to be able to call one of those tools, he adds `model` to that tool's `_meta.ui.visibility`.